`AnthropicClient` and `AnthropicOkHttpClient` are the client types of the Anthropic Java SDK for the Claude API. They sit under two import prefixes, `com.anthropic.client` and `com.anthropic.client.okhttp`. These packages are separate from the ones under `com.anthropic.models`, which hold request and response types such as `MessageCreateParams` and `Message`.

```java
import com.anthropic.client.*;
import com.anthropic.client.okhttp.*;
```

With both lines in place, the two client types resolve in a Java source file.